**Our team hosts a remote MCP server with NAIC data. Does every analyst have to enter the URL in Claude?**

No. An Owner of your organization adds the server a single time. The Owner goes to Organization settings > Connectors, chooses Add > Custom > Web, and enters the server URL.

After that, each person who wants to use it has two steps of their own:

1. Connect the server from their connectors.
2. Turn it on from the + menu in the conversation where they need it.

So the Owner's setup makes the organization's remote MCP server available in Claude, and the individual user connects it and switches it on. Claude Academy's reserve review walkthrough uses this setup so that Claude can pull prior filings and state bulletins from the organization's own NAIC data source.